**`coordinate` on a `left_click` call**

`coordinate` tells your application where a `left_click` should land, and it is optional in Claude Platform's computer use toolset (`computer_toolset_20260801`). When the field is present, it holds an x and y position in the pixel space of the screenshots you returned. When Claude omits it, the click belongs at the cursor's current position. In Python, read the field with `.get` and handle the `None` case, as this placeholder handler does:

```python
def click(coordinate=None):
    if coordinate is None:
        return "clicked at current cursor"
    x, y = coordinate
    return f"clicked at ({x}, {y})"


def handle_left_click(tool_input):
    return click(tool_input.get("coordinate"))
```